Prefetch, bigger pages, programmatic tool calling and subagents all leave a Claude API agent with fewer calls to wait through. Prefetch means fetching in advance the lookup that every task starts with. Bigger pages means returning larger pages for long results. Programmatic tool calling fits a run of calls that ends in a sum, a filter or a count. Subagents on a smaller model fit lookups that are independent of one another.